The Ravio MCP, Ravio's integration that connects Claude to its compensation benchmarks and to a user's own pay and salary bands, includes four explanation tools. The Claude marketplace listing names them as follows:

```
explain_band_market_target
explain_benchmark_differential
explain_category_gender_pay_gap
explain_employee_target
```

Each name opens with `explain`. Two of the four end in `target`, one refers to a benchmark differential, and one to a category's gender pay gap.